**I'm halfway through linking our AWS account to Anthropic. Will it ask why we use the account, or only for the ID?**

It can ask. When you link an AWS account or a Google Cloud project in Anthropic's Verification Portal (portal.anthropic.com), the portal can show a question about what the account is used for. It comes after you grant verification access in your cloud and before you click **Verify**. There are two answers: **Internal use** and **Customer use**.

Decide before you reach that screen. Some access levels work only with **Internal use**, and changing your answer later takes Anthropic support. If your company has both kinds of use, keep them in separate cloud accounts.